**`channel.tf`: the generated file in a Claude Tag import**

`channel.tf` is the file where Terraform writes a resource block holding the stored settings of a Slack channel already set up in Claude Tag. Add an `import` block in place of a hand-written resource:

```hcl
import {
  to = anthropic_beta_claude_tag_slack_channel.incidents
  id = "slch_011CZkZmRt4vNq8sHbYw2KdX"
}
```

Run `terraform plan -generate-config-out=channel.tf`, review the generated settings, and run `terraform apply`. The stored settings are kept, and the `import` block can then be deleted. Workspaces follow the same procedure. The Claude Tag API is in beta for Claude Enterprise organizations only.